**Q: I remember Claude on Bedrock meaning `InvokeModel` or `Converse`. Do I have to rework my Claude API request bodies to run there?**

On the `bedrock-mantle` endpoint, the body keeps its shape. `InvokeModel` and `Converse` belong to the other Amazon Bedrock endpoint, `bedrock-runtime`. Claude in Amazon Bedrock on `bedrock-mantle` serves the Messages API, accepts the request body shape you already send to the Claude API, and streams with standard SSE.

The URL follows this pattern, with your AWS region in place of `{region}`:

```
https://bedrock-mantle.{region}.api.aws/anthropic/v1/messages
```

For `us-east-1`, that gives `https://bedrock-mantle.us-east-1.api.aws/anthropic/v1/messages`. Name the model in the `model` field with an ID such as `anthropic.claude-opus-5-5`.